"Add from GitHub" is the drop-down option that brings GitHub repository content into a Claude chat. To reach it, click the "+" button in the lower left corner of the chat interface and select it from the drop-down. A file browser then lets you choose specific files and folders. Claude accesses and processes the chosen content when you send your message, and uses it to inform its response. Users not yet authenticated with GitHub are redirected there first.